`ports` is an optional array of numbers on the `ccr_agent_proxy_rule_created` activity in the Claude Compliance API (`GET /v1/compliance/activities`). It holds the TCP ports, such as 443, matched by the new agent proxy rule, which decides what happens to a session's matching outbound requests. The array includes at most 100 entries. A companion boolean, `ports_truncated`, indicates when the configured set is larger and some ports have therefore been omitted.